`state-policy/<st>.json` is the per-state config file in the fraud-detection skill of Anthropic's healthcare repository that describes where to get a state's Medicaid policy text. Each file holds the state's `index` URL, a `docs[]` list, `fetchVia` and `siteArchitecture`. The configs cover 51 state sites built on about 7 distinct architectures, and the text they point to is used to adjudicate detectors D4, D19, D20 and D23. REFERENCE-DATA.md warns that these configs go stale: sites restructure, doc IDs rotate, and monthly releases bump the path. `STATES.md` has the full per-state table.